**Q: I don't yet know where to advertise or what to test first. Which part of the Automations.app PPC plugin for Claude fits that stage?**

The skill for that stage is `ppc-channel-strategy`, included in the PPC & Paid Media Skills - Automations.app plugin on the Claude marketplace. It plans PPC (pay-per-click) and paid media across three areas: paid search, paid social, and retargeting. Automations.app's listing names the moments the skill is meant for: when you are selecting channels, selecting funnel roles, or selecting first tests. Deciding where to advertise and what to test first matches two of those three uses of `ppc-channel-strategy`.